**Preparing an evaluation script for newer models**

Tomás, a machine learning engineer, compares Claude models with a shell script built on Anthropic's `ant` command-line tool. He wants to add the newer Opus and Sonnet models to the comparison, and his script sorts results using a fixed list of reasons why a response ended.

Version 2.23.0 of the `ant` CLI, released on 2026-12-21, is the one to move to. It added the models `claude-opus-5-6` and `claude-sonnet-5-6`, which are the identifiers for his model list. It also added a stop reason, the value that says why a response ended, named `schema_enforcement_failed`. Tomás should put that value in his script's list so that such results are sorted properly.

The release brought two further API additions: thinking titles, which were in beta, and support for Academy enrollments.